**Flashcards: the `BetaContentBlock` union (Anthropic C# SDK, beta Messages endpoint)**

Cover the back of each card and answer from memory. All cards concern a `BetaMessage`, the reply type of `client.Beta.Messages.Create`.

**Card 1. Front:** The declared type of `BetaMessage.Content`.
**Back:** `IReadOnlyList<BetaContentBlock>`. Each element is one of 18 variants of a discriminated union.

**Card 2. Front:** The technique for reaching the concrete block.
**Back:** Call a `TryPick*` method and read its `out` variable, as in `block.TryPickToolUse(out BetaToolUseBlock? tu)` or `block.TryPickCompaction(out BetaCompactionBlock? compaction)`.

**Card 3. Front:** The two non-MCP variants whose names end in `ToolUse`.
**Back:** `ToolUse` and `ServerToolUse`.

**Card 4. Front:** The seven non-MCP tool result variants.
**Back:** `WebSearchToolResult`, `WebFetchToolResult`, `AdvisorToolResult`, `CodeExecutionToolResult`, `BashCodeExecutionToolResult`, `TextEditorCodeExecutionToolResult` and `ToolSearchToolResult`.

**Card 5. Front:** The three MCP variants.
**Back:** `McpToolUse`, `McpToolResult` and `McpToolListing`.

**Card 6. Front:** The six variants left over after cards 3 to 5.
**Back:** `Text`, `Thinking`, `RedactedThinking`, `ContainerUpload`, `Compaction` and `Fallback`. Two plus seven plus three plus six gives 18.

**Card 7. Front:** Whether a response block can be placed directly into the content of the next request.
**Back:** It cannot. The response type `BetaContentBlock` is not assignable to the request type `BetaContentBlockParam`.

**Card 8. Front:** The method that converts one into the other.
**Back:** C# has no `.ToParam()`. Construct the param from the block's JSON with `new BetaContentBlockParam(block.Json)`.